# Operating a self-hosted sandbox in Claude Managed Agents

Claude Managed Agents (beta, header `managed-agents-2026-04-01`) runs an agent's tools inside a sandbox, an isolated workspace where commands execute and files live. In a cloud environment, Anthropic runs that sandbox. In a self-hosted sandbox, a program you run, called a worker, carries out the agent's bash and file tool calls on your machines.

Self-hosting makes you the operator of the worker hosts, which brings four duties:

1. Hardening the sandbox image.
2. Controlling network egress, meaning the outbound traffic from the sandbox.
3. Storing and rotating the environment key, the credential the worker authenticates with.
4. Isolating sessions from each other.

Several conveniences of the cloud environment also disappear. A cloud sandbox starts with runtimes and packages preinstalled, while a self-hosted one contains whatever your worker provides and nothing more. An agent that needs a particular interpreter depends on you to supply it.

Getting inputs into the sandbox is your job as well. The `file` and `github_repository` session resources are cloud environment features, so with self-hosting you stage input files yourself and mount your own GitHub repository.

Two more features are tied to cloud environments: repository skill discovery, and environment variable credentials in vaults. Neither one is available to a session that runs in a self-hosted sandbox.

The key-handling duty has a platform exception. On Claude Platform on AWS and Claude Models on Google Cloud (Anthropic managed), the worker uses the platform's credentials, and no environment key is involved.